# Lab protocol: measuring compaction triggers on Claude Haiku 5.5

To test compaction at a token threshold (the Messages API feature that summarizes a conversation once its prompt reaches a trigger size), you can follow the design Anthropic used on October 21, 2026.

**Configuration**

1. Use Claude Haiku 5.5 with no tools, adaptive thinking, and its default effort, `medium`.
2. Turn on the 5-minute cache and automatic caching, with a cache breakpoint on a 5,000-token system prompt.
3. Send 45 requests in one conversation, adding 10,000 tokens of filler text with each user turn.
4. Keep assistant turns to one word, except that a reply containing a compaction block goes back whole.
5. Run three sessions per setting and price them from the `usage` fields at list prices.

**Anthropic's results**

| Setting | Cost per session |
| --- | --- |
| No compaction | $0.729 USD |
| 150,000 tokens (default) | $0.272 USD |
| 90,000 tokens | $0.082 USD |
| 50,000 tokens | $0.075 USD |

Sessions within a setting agreed to within 4%.

**Observations to record**

- *Overshoot.* Compaction starts at the first request whose whole prompt has already reached the trigger, so prompts can exceed it. The summary was written from that prompt plus 44 tokens, up to 7,269 tokens beyond the trigger. At 90,000, the largest prompt held 97,269 tokens.
- *What is counted.* The measured size covers the system prompt, cache reads, and cache writes. Anthropic confirmed the system prompt's part with three additional sessions that paired a 22,000-token system prompt with a 50,000-token trigger.

**Limitation.** Because the text was filler, the summaries were short, at 184 to 640 output tokens. Record summary length when you repeat the test on real conversations.